**Zoom `imchat:read:admin` versus `imchat:write`: what's the difference?**

One is for reports and the other is for sending. Both are classic OAuth scopes in Zoom's Chat group, as listed in the Zoom plugin's `classic-scopes.md` reference.

`imchat:read:admin` is described as "View all users history and channels". It has two associated APIs: Get chat message reports and Get chat sessions reports.

`imchat:write` is described as "Send a team chat message to a Zoom Team Chat user or channel". Its only associated API is Send IM messages. The two scopes have no API in common, so the report APIs are not listed under `imchat:write` and Send IM messages is not listed under `imchat:read:admin`.